House style at a parking-meter software firm favours named constants over string literals, so a Go engineer adding Claude to the dispute-letter feature plans to refer to the newest model by a predefined name. She assumes the name exists because the model does.

In the Claude API Go SDK, that assumption needs checking. The typed `anthropic.ModelClaude*` constants lag model launches, and a given release may carry them only for previous-generation models. Before her code depends on such a constant for a current model, she should read the SDK release notes to confirm that her release includes it.

If the constant is missing, the plain id is available, since `anthropic.Model` is an alias for `string` and string ids work for every model on every SDK version. She can also satisfy the house style with a constant of her own for Claude Opus 5.6:

```go
const letterModel = "claude-opus-5-6"
```